Before asking Claude in everyday words to work with Dropbox files, a user has three steps to finish: installing a plugin, going through Dropbox OAuth authorization when the prompt appears, and looking over the requested permissions. Plain-language requests follow once those are done. These are the usage instructions given for the Dropbox plugin for Claude in its Claude plugin marketplace listing.